**Does Safety Correspondence have its own failure rules, separate from Transcripts, when the bucket stops accepting writes?**

They share one rule. In Enterprise Frontier Safeguards (EFS, in beta), Transcripts are readable copies of prompts and responses, and Safety Correspondence covers Safety Cases, Safety Notices, and your Safety Case Responses. A write failure for Safety Correspondence is handled the same way as one for Transcripts: while Anthropic can't write to that bucket, you don't receive Transcripts or Safety Cases there. On Claude Platform and Claude Platform on AWS, a failure of this storage alone doesn't block requests. Sealed Safety Data is the category that behaves differently, since Anthropic might refuse requests after a grace period of up to 24 hours when its bucket is unwritable.